To print a new session's identifier and state, TypeScript code for Claude Managed Agents reads `session.id` and `session.status` from an awaited SDK result. Producing that result takes little input in the minimal case: a versioned agent reference, `agent: { type: "agent", id: agent.id, version: agent.version }`, then `environment_id: environment.id`, and finally `async_tools: { type: "enabled" }`. The agent and environment must have been created already. The method that receives these three values is `client.beta.sessions.create`.